**I've just started a `/launch-your-agent` session and I'm curious how it finishes. What will I be looking at when it's all done?**

You'll be looking at your agent's overview page. The anthropics/launch-your-agent project file, CLAUDE.md, makes that page the "closing interface" of the skill, which walks a technical founder through building an agent on Claude Managed Agents from inside Claude Code. At the end, the page is reopened in the browser. By then it carries four things: the run log, the verdicts, the schedule and links to the Console. It is the same HTML file the skill wrote earlier and has been editing in place.